The "M&A Diligence — Standard" schema in the tabular-review skill of Anthropic's claude-for-legal repository has 21 columns for a buy-side review of a target's contracts. Their ids, in order, are `counterparty`, `agreement_type`, `effective_date`, `term`, `auto_renewal`, `termination_for_convenience`, `termination_notice`, `change_of_control`, `assignment`, `exclusivity`, `liability_cap`, `indemnification`, `governing_law`, `dispute_resolution`, `most_favored_nation`, `minimum_commitments`, `ip_ownership`, `confidentiality_term`, `insurance_requirements`, `audit_rights` and `notices`. The set is a default, and columns are added or removed to fit the deal.